**Do I get to see and edit TRES plugin feedback before Claude sends it?**

You do. Step 4 of `tres-request-skill-update`, the feedback skill in the TRES Finance plugin for Claude Code, tells Claude to show a preview, revise it if you want edits, and proceed only on your explicit confirmation. The preview opens with these lines:

```
Headline: {concise summary — max 80 chars}

Category: {Bug report | Feature request | Improvement | New skill idea | MCP issue | Positive feedback | General}
Area: {skill name, "MCP", or "General"}
Org: {orgName}
```

Below them comes a structured description that covers context, substance (the core issue, idea or praise), supporting details and impact, followed by a comma-separated Tags line. Claude then asks: "Here's what I'll submit — does this capture everything? Want to change anything?"